**Q: What belongs in the Focus box of the teacher guide?**

The Focus callout in the teacher guide of Anthropic's `k12-check-for-understanding` skill is three or four short sentences, one thought each, with students as the subject. It covers what students do, put in a teacher's words. It gives the constraints that the confirmed focus carries, which are things like the number range, denominator set, operation and representational form, and those get a sentence of their own. It also says why this focus matters now.

The callout is stated as a fact about the mathematics, not as an account of how the focus was settled. In the template it is the `<div class="lc-focus">` element.